Exporting login history from TRES Finance involves no currency, no limit and no timestamps. The only arguments are `exportFormat: String!`, `exportName: String!` and `outputFormat: ReportOutputFormat`, and the response carries `success` and `reportId`. The tres-report-create skill of the TRES Finance plugin for Claude Code flags this as a different shape from other reports; it belongs to the `LOGIN_HISTORY` report and its query, `loginHistoryExport`.

```graphql
query($exportFormat: String!, $exportName: String!, $outputFormat: ReportOutputFormat) {
  loginHistoryExport(exportFormat: $exportFormat, exportName: $exportName, outputFormat: $outputFormat) {
    success
    reportId
  }
}
```